When Claude Desktop on third-party (3P) refuses an identity-provider sign-in callback because of its referrer, the app log shows which host was rejected. The host of the authorization URL is already accepted as a referrer, and other hosts can be allowed alongside it. Copy the hostname from the log and add it, separated from any others by a space, to `additionalRedirectReferrerHosts` in the `inferenceIdpOidc` object (since version 2.7032.0).